Word documents, PowerPoint decks and links are offered as a chip to download or open in a hillclimb `report.html` (claude-api skill, state schema v2). On the `Attachment` object that describes the artifact, docx, pptx and anything else fall under the `kind` value `file`, and links fall under `url`. A reader can collapse or reveal an attachment with the Hide/Show toggle, which every kind has.

```json
{ "kind": "file", "ref": "inputs/proposal.docx", "alt": "Proposal draft" }
```